Claude skills are useful when the quality of a task depends on specific materials: examples, templates, domain knowledge or assets. A skill packages them together so quality stays consistent. A brand compliance skill bundles logo files, color codes, approved fonts and layout templates. A technical documentation skill references notation guides and terminology standards and uses diagram templates. A legal contract skill checks against standard terms, validates regulatory requirements, and applies clause libraries and approval checklists.